`MAX_MCP_OUTPUT_TOKENS` is the environment variable that sets the maximum number of tokens Claude Code allows in an MCP tool's output. The default is 25,000 tokens. Set it in your shell before you start Claude Code:

```bash
export MAX_MCP_OUTPUT_TOKENS=50000
claude
```

It governs tools that don't declare their own limit. A separate, fixed threshold also exists: the transcript viewer displays a warning whenever any MCP tool output goes over 10,000 tokens.